**I finished the 4Ds lesson in AI Fluency for Students. Is that the complete treatment of the framework?**

No, that lesson is only an introduction. The 4D Framework lesson in Claude Academy's AI Fluency for Students course presents the four competencies of the AI Fluency Framework (Delegation, Description, Discernment and Diligence) in a video, with key takeaways and a foundational exercise. The full breakdown of the framework is in a separate course called "AI Fluency: Framework and foundations". That course also contains many practical exercises, so it is the one to take if you want more detail on the 4Ds or more practice applying them.